**Q: I inherited this query for our Claude Code self-hosted runners. What do the numbers mean, and does it only work at `--capacity 1`?**

```text
sum by (ccr_session_id) (claude_code_cost_usage_total)
and on (ccr_session_id)
label_replace(
  claude_code_self_hosted_runner_session_idle_seconds > 600,
  "ccr_session_id", "cse_$1", "session_id", "session_(.*)"
)
```

You get one result per session that has been idle for over ten minutes. The value is the cost in US dollars that the session's Claude Code process has counted so far. There is no capacity restriction: the query works at any runner `--capacity`. To join a different Claude Code metric to the runner's idle metric, replace `claude_code_cost_usage_total` with it. Self-hosted environments are in public beta on Team and Enterprise plans.